An engineer at a booking startup inherits a Python web API built on FastAPI. It calls outside services through httpx, talks to its database through SQLAlchemy, and uses asyncpg in a few places. He would like to observe all of these pieces without writing monitoring hooks for each library by hand.

Pydantic's Logfire plugin in the Claude marketplace addresses this case. According to its listing, it adds Logfire observability to Python applications "with auto-instrumentation for FastAPI, httpx, asyncpg, SQLAlchemy, and more." Auto-instrumentation means the instrumentation for a library is set up automatically rather than coded manually.

All four libraries in his stack are named in that list, so he can install the plugin from https://claude.com/marketplace/plugins/logfire. The words "and more" mean the list is not complete, but the listing names only those four.